A bookkeeper who serves several local shops is asked by a florist whether a new AI tool is secure enough to link to her accounting software. He wants specifics to pass along instead of a general reassurance.

Anthropic's Claude for small business page gives him three. It says that Anthropic's security controls are independently audited to the SOC 2 Type II standard. It says that customer data is encrypted both in transit and at rest, meaning while it moves between systems and while it is stored. It also says that safeguards are built into the product and the models to protect customers from vulnerabilities and to help keep their business and data safe. These are Anthropic's own statements about its offering. For full details, Anthropic points readers to its Trust Center.